A `@beta_tool` function is a synchronous custom tool, and it may outlive the session that called it. When a self-hosted Claude Managed Agents session (beta) is stopped, a Python SDK worker has no way to cancel such a tool. It gives these calls up to 150 seconds in total to finish. For any that remain, it posts an error result for the call while the tool itself continues to run.